A member's own first install of a plugin produces two records in the Claude API's `GET /v1/compliance/activities` feed: `user_action`, because it was explicit, and `first_delivery`, because the fetch created their install record. Explicit updates and downloads also count as `user_action`, while a background sync that first delivers a distributed plugin counts as `first_delivery`. In each case the served version's archive was fetched to install or update the plugin in Claude Code, the Claude desktop app, Claude in the browser or a cloud session, and the activity type is `claude_plugin_downloaded`.